**Q: Can Claude connect to Filevine?**

Yes. The Claude marketplace lists a Filevine plugin at claude.com/marketplace/plugins/filevine-api. According to that listing, it connects Claude to Filevine through the Filevine API "to securely access and work with Filevine data and functionality." The plugin is also called the Filevine API Connector, and the marketplace page carries an "Add to Claude" button. The connection runs through Filevine's own API, so what Claude reaches in Filevine is the data and functionality that the API makes available through the plugin's supported operations.